Mei wrote one Go helper to process every organization inventory she pulls from Anthropic. It compiles for most of her lists, but the compiler rejects it with a type mismatch when she passes in the list of API credentials.

The cause is the return type. In the Anthropic Go SDK, the beta method `client.Beta.Organization.APIKeys.List` takes `anthropic.BetaOrganizationAPIKeyListParams`, calls GET /v1/organizations/api_keys, and returns `*pagination.Page[anthropic.BetaAPIKey]`. The `List` methods for external keys, federation issuers, federation rules and federation rule workspaces return a different generic type, `*pagination.PageCursor[...]`. A helper typed for `PageCursor` therefore needs a separate version for API keys. Here `client` is the SDK client and `ctx` is a `context.Context`.

```go
var query anthropic.BetaOrganizationAPIKeyListParams

var keys *pagination.Page[anthropic.BetaAPIKey]
keys, err := client.Beta.Organization.APIKeys.List(ctx, query)
```